**Agent Skills on the Messages API**

Agent Skills on the Claude Messages API are turned on by the `container` parameter, used alongside the code execution tool. The call is the ordinary `client.messages.create(...)`, with no beta header. In Python:

```python
client.messages.create(
    model="claude-opus-5-6", max_tokens=16000,
    container={"skills": [{"type": "anthropic", "skill_id": "docx", "version": "latest"}]},
    tools=[{"type": "code_execution_20260521", "name": "code_execution"}],
    messages=[{"role": "user", "content": "Write a one-page project summary"}],
)
```

This surface is separate from Managed Agents. It makes no use of `client.beta.agents`, `sessions` or `environments`.